Yuki manages a community choir's online rehearsals and wants a running log of when each Zoom call begins, when it finishes and who shows up.

The usage example in the partner-built Zoom plugin's WebSocket connection reference, in Anthropic's knowledge-work-plugins repository, covers those three events. Here `client` is an instance of the example `ZoomWebSocketClient` class, and `client.on()` registers a function for an event name:

```javascript
client.on('meeting.started', (payload) => {
  console.log(`Meeting started: ${payload.object.topic}`);
});

client.on('meeting.ended', (payload) => {
  console.log(`Meeting ended: ${payload.object.uuid}`);
});

client.on('meeting.participant_joined', (payload) => {
  console.log(`Participant joined: ${payload.object.participant.user_name}`);
});

client.connect();
```

Each handler reads a different field: `payload.object.topic` for `meeting.started`, `payload.object.uuid` for `meeting.ended` and `payload.object.participant.user_name` for `meeting.participant_joined`. The example registers all three handlers first and calls `client.connect()` last.